`report_findings` is a custom tool given to subagents, the parallel agents that each handle one subtask, in Anthropic's Python orchestration mode example for the Claude API (`claude-opus-5-6`). Its description says to call it exactly once, when done investigating, and that the call ends the task. The schema requires two fields:

- `summary` is a string with two or three sentences of synthesis.
- `findings` is an array of objects, each requiring `claim` (one sentence), `evidence` (file, line or command output) and `severity`.

```python
"severity": {
    "type": "string",
    "enum": ["high", "medium", "low", "info"],
},
```